**Worked example: tracing scheduled task runs through the Compliance API**

A Claude Enterprise organization has two scheduled tasks that run in the cloud. Priya owns a Cowork task that drafts a weekly summary. Marco has a Claude Code cloud scheduled task that tidies a repository. An administrator wants to see what each run did.

**Step 1: choose the endpoints.** The remote session endpoints return Cowork sessions that run in the cloud, Claude Tag sessions started in Slack, and sessions in the new projects experience. The administrator calls them with a Compliance Access Key holding `read:compliance_user_data`.

**Step 2: find Priya's runs.** Cowork scheduled runs show up as remote sessions, each with the same owner as the task, so Priya is the listed owner. The list endpoint returns owner, organization, status, timestamps, `product_surface`, and `scheduled_task_id`. That last field names the task whose run started the session, so grouping by it collects the weekly runs. Status is available because these sessions are remote, whereas local sessions on users' machines carry no `status`.

**Step 3: read the transcripts with care.** A `user` message in a remote transcript is not always from a person, so the administrator does not assume that Priya typed each one. The transcript also may not include every message that Claude received.

**Step 4: look for Marco's runs.** None appear. Every run of a Claude Code cloud scheduled task is a Claude Code cloud session, and neither the local nor the remote family returns those unless they belong to a project in the new projects experience. Marco's task is outside any such project. Had a run belonged to one, it could be returned, with the `project_ids[]` filter as the parameter to consult; coverage of the new projects experience is in beta.